**Q: My understanding is that the inventory skill in Claude's AI Governance Legal plugin records, for every AI system separately, what role applies under the EU AI Act and how risky the system is. Have I got that right?**

Yes. The skill is called `ai-inventory`, and it is an EU AI Act inventory kept per system. For each AI system it tracks a role, drawn from provider, deployer, importer, distributor, authorized representative and product manufacturer. It also tracks a risk tier for that system, and the tiers include prohibited, high-risk and limited. Because the inventory works system by system, the role and the tier are recorded against each individual AI system.